The `model` named in a Claude API advisor tool definition (beta) cannot be chosen independently of the request's top-level `model`. The first is the advisor, consulted for planning, and the second is the executor, which generates most tokens. The advisor must be at least as capable as the executor, and an invalid pairing is rejected with `400 invalid_request_error`. A `claude-sonnet-4-6` executor, for example, accepts `claude-opus-4-8` or `claude-sonnet-4-6` itself as advisor, while a `claude-opus-4-8` executor does not accept `claude-sonnet-4-6`.